The estate platform's balance sheet, as used by the `estate-and-tax-brief` skill in Anthropic's Claude for Financial Advisors plugin, lists each major asset or account, how it is owned and who it pays on death, as a platform such as Wealth.com has it on file. The skill treats it as the record as it stands, not as the plan's intent. It can stand in for the custodian on the "actual" side in Step 4, which gathers what the accounts really show, while intent is drawn from the plan structure.